By default, a runner in a Claude Code self-hosted environment (a public beta for Team and Enterprise plans) works on one cloud session at a time. A higher limit lets it take several sessions concurrently, and all of them still belong to the single owner to which the runner is locked. Whatever number you choose should be the same across all runners in that environment. No environment variable controls the limit, so it has to be given on the command line, through the `--capacity <n>` flag, whose default value is `1`.